**`/ralph-loop` arguments?**

There are three: a task prompt and two optional flags. The Ralph Loop plugin for Claude Code gives this argument hint for its `/ralph-loop` command:

```
PROMPT [--max-iterations N] [--completion-promise TEXT]
```

`PROMPT` is the task that Claude works on and is fed again on each iteration of the loop. The square brackets mark the other two as optional. `--max-iterations N` sets a maximum number of iterations. `--completion-promise TEXT` sets the completion promise, a statement that Claude may output only when it is completely and unequivocally true. A call with a prompt and a promise looks like this:

```bash
/ralph-loop "Your task description" --completion-promise "DONE"
```